Looking after websites for a dozen clients makes Ingrid, a freelance designer, cautious. She likes the idea of having Claude manage their policies and banners, yet she worries that a loosely worded request could erase the wrong client's site or lock in a draft she hasn't finished reading.

The listing for the iubenda plugin for Claude speaks to this worry. It says: "Claude asks before anything final or permanent, like finalizing a policy or deleting a site." Those two actions are examples of the wider category, which is anything final or permanent. By the listing's account, if Ingrid uses the plugin and her request leads to deleting a site, Claude asks her first, and the same happens before a policy is finalized. She gets a chance to check the client and the document before she answers.